**Microsoft Graph admin consent for Claude for Outlook**

Microsoft Graph admin consent is a one-time, tenant-wide grant that Claude for Outlook needs, because the add-in reads mail and calendar data through Microsoft Graph. A Global Administrator or a Cloud Application Administrator gives it, and the requirement holds regardless of which platform serves the model. Completing the step before deployment means that users are not prompted individually. The Graph token stays in the user's Outlook client and is never sent to the organization's gateway or to Anthropic.